**`previous_message_id` and streamed responses**

`previous_message_id` is the field of a continue request that names the response to build on in a message thread (Claude API beta, header `message-threads-2026-08-12`):

```json
"thread": {"type": "continue", "previous_message_id": "<previous id>"}
```

With streaming, the value becomes known early, because the `message_start` event carries the response `id`. It is not safe to use yet. A continue request that goes out while the previous response is still generating can return a 404 error. Hold the `id` until the `message_stop` event has arrived, then send the next turn.